Data silos have long complicated industrial operations, and legacy infrastructure has traditionally been difficult to integrate with other systems. According to Anthropic's customer story about IFS Nexus Black, Claude can bridge those silos because a protocol eases the connections between systems, older ones included. That protocol is the Model Context Protocol, or MCP, which Anthropic built and released as open source.